**Long gap before every single turn, Claude Sonnet 5.5. Keep-alive pings or 1-hour cache?**

Choose the 1-hour prompt cache setting. Keep-alive requests, the small extra Claude API calls that refresh a 5-minute cache entry, cost more than the 1-hour setting in Anthropic's 20-issue triage measurement on Claude Sonnet 5.5 whenever a pause of 6 minutes or more came before every turn. Anthropic compared the two by re-billing each keep-alive session's own tokens at 1-hour cache prices. The keep-alive penalty grew with the length of the pause:

| Pause before every turn | Keep-alive cost against 1-hour setting |
| --- | --- |
| 6 minutes | 7% more |
| 20 minutes | 9% to 10% more |
| 45 minutes | 66% to 73% more |

The 6-minute figure leaves out one run in which two keep-alive requests timed out.